The Claude marketplace listing for the Power BI Skills - Automations.app plugin names six skills under the heading "What's included". They are `power-bi-dax-measures`, `power-bi-incremental-refresh`, `power-bi-metric-reconciliation`, `power-bi-performance-diagnostics`, `power-bi-power-query`, and `power-bi-refresh-triage`. Each name begins with the prefix `power-bi-` and is followed in the listing by a one-sentence description of the task the skill handles.